A team still waiting for its Claude organization Owner to provision @Claude in Slack can start setup anyway. All it takes is a local Claude Code session in the kit's repository, with no admin involved. From that session, and with Claude Tag not yet provisioned in any form, a team member can work through Phases 0–3 of Anthropic's On-Call Kit.